**Design note: credentials for a C# worker that calls Claude**

*Context.* A background worker written in C# sends requests to the Claude API through `AnthropicClient`, the client class in the Anthropic C# SDK. It runs on developer laptops and in production, and the team wants the same construction code in both.

*Constraint.* The client cannot call the API without a credential, and an unauthenticated request is rejected with status 401. The credential does not have to appear in code or in a client option, though, because the SDK can discover one from a CLI sign-in or from Workload Identity Federation.

*Decision.* The worker builds its client with no initializer:

```csharp
using Anthropic;

AnthropicClient client = new();
```

Developers rely on a CLI sign-in, and production relies on federation. This form of construction also reads environment variables, so an operator can configure the process from outside.

*Fallback.* Where discovery is not used, the credential is passed explicitly. The SDK allows setting properties by hand, and allows combining that with environment configuration. The two properties hold different things:

- `AuthToken` takes an access token, such as one that federation issues.
- `ApiKey` takes a Developer API key, for example `new() { ApiKey = "my-anthropic-api-key" }`.

*Condition to remember.* If the team adopts a personal key or a service account key that is scoped to the organization, requests must name the workspace by sending its ID in the `anthropic-workspace-id` header.